An online furniture store wants new descriptions for its whole catalog before next week's relaunch. The developer has been sending one Claude API request per product in a loop and paying full price, although nobody reads the results until the next morning.

The Batch API on Claude Platform fits this job. It takes 50% off every token of a request, and in exchange the results arrive any time within 24 hours. The discount covers cached tokens too, so if the store's shared style guide is served through prompt caching (reuse of repeated context), those tokens are also half price.

The developer should submit the catalog requests through the Batch API and schedule the relaunch around the full 24-hour window, since results can come back at any point inside it.